**Iterating the result of `targets.list` (Python SDK)**

`targets.list` in the Claude Tag API returns the places where a Bundle, a named set of access, is attached. The list is paginated, and a `for` loop in the Python SDK fetches more pages as needed.

```python
client = anthropic.Anthropic()

targets = client.beta.organization.claude_tag.bundles.targets.list(
    "capp_011CZkZjLP1cWxj5EtMmdgbq"
)

for target in targets:
    print(f"{target.id}: {target.type}")
```

Each line shows a `btgt_` ID and a type such as `slack_channel`. The API is a beta for Claude Enterprise organizations, and targets don't show all of Claude's access.